The `WWW-Authenticate` header sent by a Model Context Protocol (MCP) server has a `scope` parameter, and SEP-2207 says `offline_access` does not belong in it. MCP servers acting as OAuth 2.0 Protected Resources SHOULD NOT include that scope there, since `offline_access` is how a client asks an Authorization Server for a refresh token, and refresh tokens are not a resource requirement. SEP-2207 was created on 2026-02-04 and is a Final historical record, so the current MCP specification is authoritative.